At a ski resort, a developer wires a lift-maintenance agent to a work-order MCP server. The request that stored the login succeeded, and she is tempted to call the job done.

That success says nothing about the server. She created a `wag` credential, a workload authorization grant in Claude Managed Agents (beta, available by request) that lets an agent call an MCP server under its own identity, and creating one never contacts the server. The test is a real session:

1. Send a message that needs one of the server's tools, such as listing open work orders. Confirm the tool call if it requires approval.
2. Look through the session's events for `agent.mcp_tool_result` carrying the tool's output.
3. If the work-order server offers logs or a dashboard, verify that the call is recorded under the maintenance agent.